Explicit user approval was still required for most operations in Anthropic's coding tool at the time of its October 8, 2025 article on sandboxing. Only safe commands, `echo` and `cat` being the examples given, were allowed automatically, on the basis of static analysis. Otherwise the tool started read-only and asked before it modified anything or ran a command. Anthropic called this existing arrangement the permission-based model of Claude Code.